While reviewing open pull requests, a backend developer named Tomás finds one that no human teammate wrote, and he wants to know where the request came from. He also looks for a sharing toggle on a report published for his team and can't find one.

Both came from Claude Tag, Claude working in his team's Slack channels. Its work carries its identity: Slack posts come from the Claude app, and commits and pull requests show the Claude GitHub App and link back to the Slack thread. Following that link takes Tomás to the plan, progress and result.

The toggle is missing because there isn't one. Who can open an artifact that Claude Tag published follows access to the source Slack channel, with no share setting to change.